**Tool runner migration: what stays fixed and what shrinks**

The tool runner, `client.beta.messages.tool_runner()` in the Anthropic Python SDK's beta namespace, can replace a hand-written loop without altering the result. An example agent on `claude-opus-5-6` has two tools, `create_calendar_event` and `list_calendar_events`, and is asked to check Monday, March 30, 2026 and book a conflict-free planning hour. Its output is identical in the manual version and the runner version. The program itself drops to roughly half as many lines, and every tool's schema ends up next to that tool's implementation.